Cox Communications reduced what it spends on validating and enriching sales leads by 86% using Claude, as reported in a Claude customer case study dated June 29, 2026. Accuracy in that work climbed from 18% to 97%. The case study also reports that the preparation a Cox seller does ahead of a sales call shrank from hours to minutes.